**Memory tool setup on the Claude API**

The memory tool lets Claude keep files under `/memories` that persist across conversations, and it is available on all Claude 4 and later models. Setting it up has two parts. First, put the entry below in the request's `tools` array. Second, write a client-side handler, meaning code in your own application, that carries out every memory command Claude requests. That handler must refuse any path that falls outside `/memories`, a safeguard known as path traversal protection.

```json
{"type": "memory_20250818", "name": "memory"}
```